# TopCounsel by The L Suite: Recommendations Drawn From In-House Counsel

TopCounsel by The L Suite is a plugin listed in the Claude marketplace. It helps a user find the right outside counsel for a specific matter. Two terms explain how it works. In-house counsel are lawyers who work inside an organization as its own legal staff, and outside counsel are external lawyers whom an organization engages for legal work. TopCounsel's recommendations of outside counsel come from in-house counsel.

The insights and rankings behind those recommendations come from The L Suite, which makes the plugin. The L Suite describes itself as "the leading community of 5000+ inhouse counsel."

The L Suite calls its ranking algorithm proprietary and says that five inputs drive it:

1. Overall aggregated member sentiment.
2. The speaking engagements and content of each outside counsel.
3. Evidence of expertise provided by outside counsel.
4. Outside counsel interviews.
5. Other internal datasets.

By The L Suite's account, then, a ranking combines more than one kind of input. Member sentiment is taken in aggregate from The L Suite's community. Three further inputs concern the outside counsel themselves: their speaking engagements and content, the evidence of expertise that they supply, and interviews with them. Other internal datasets complete the list.